**Claude called my tool without a required parameter. Abort the conversation?**

There's no need to. When your code detects an invalid tool call in a Claude Messages API response, answer it with a `tool_result` block that says what was wrong and carries `"is_error": true`. Claude can then make the call again with corrections.

Suppose a `get_weather` tool requires `location` and the `tool_use` block's `input` lacked it. The `user` message that you send back could be:

```json
{
  "role": "user",
  "content": [
    {
      "type": "tool_result",
      "tool_use_id": "toolu_01A09q90qw90lq917835lq9",
      "content": "Missing required parameter: location",
      "is_error": true
    }
  ]
}
```

The wording in `content` is yours to choose, as long as it states the error. `tool_use_id` matches the `id` of the invalid call.